**Max JWT-SVID lifetime Anthropic accepts from Idira SWA? Which setting?**

The limit is `3600` seconds, one hour, and the setting is the trust domain's `jwt.token_ttl` in Idira Secure Workload Access (SWA). A value of exactly `3600` is allowed, and so is anything lower.

The limit applies to Workload Identity Federation, where a workload exchanges its JWT-SVID (the short-lived JWT carrying its SPIFFE ID) for an Anthropic access token to call the Claude API. By default, Anthropic rejects JWT-SVIDs that last longer than `3600` seconds, so a trust domain with `jwt.token_ttl` at `5400`, for example, issues tokens that are rejected under that default. Check the value before connecting the workload.